"The export failed," reports a genealogy research agent whenever it requests a complete parish register from the archive's MCP server, although the MCP server's own records show that the data was sent. Lookups for a single family work every time. The agent is deployed on a self-hosted Claude Managed Agents server.

The register is probably too big. A self-hosted server applies an 8 MiB limit to MCP tool results. A result over that size is refused, and the model reads an error in its place, so none of the register reaches the agent. To get the data through, keep every MCP tool result within 8 MiB. In this product, that could mean having the MCP tool return one decade or one surname per call, and telling the agent to ask for narrow slices.